`/claude-api managed-agents-secure`, the subcommand of Claude Code's bundled `claude-api` skill that compares a Claude Managed Agents (beta) agent with the security guide, has two prerequisites. It reads the agent with the `ant` CLI, so that CLI must first be set up for the agent's workspace, as the CLI quickstart shows. It also needs a current version of Claude Code, which you get by upgrading:

```bash
claude update
```